A developer at a print shop lets Claude submit artwork to customers' web portals. Beyond keeping attachments to a certain folder, she has house rules about which files may go out, and she has started writing her own path comparison with string prefixes.

The beta browser toolset (`browser_toolset_20260801`) in the Anthropic TypeScript SDK accepts a custom `filePolicy`, the check that the SDK runs on `file_upload` calls before they reach her driver. She writes one by implementing `BetaFilePolicy`. For the path check, she builds on `betaCheckUploadPath(path, roots)` instead of her own comparison. That helper is exported beside `BetaNodeFilePolicy`, the policy that the SDK ships:

```ts
import { betaCheckUploadPath } from '@anthropic-ai/sdk/helpers/beta/toolsets/node';
```

Her implementation is then passed as the `filePolicy` option when she constructs the toolset. An exception thrown from a `filePolicy` refuses the call.